**A few minutes of checking before spending on every case**

A full pass of an eval for a Claude app costs tokens and time, and a miswired runner or grader wastes both. The runner is the script that executes the app on each input, and the grader is what scores the results. Most faults in how they are connected can be found in minutes, ahead of any paid full run. The step that finds them is the eval audit, for which the Claude API skill supplies a checklist.